Two hours before a client meeting in another city, a sales director is in a taxi with a draft agreement to review and little background on the client's industry. His laptop is in his checked bag, but his Android phone is in his hand. Anthropic says the Claude Android app, announced on July 16, 2024, offers advanced reasoning, which it describes as help with tackling complex problems. The two examples Anthropic gave match his day closely: analyzing contracts while traveling, and conducting market research to prepare for a meeting. He can ask Claude to work through the agreement with him and then help him research the market before he arrives.